The Lusha plugin for Claude includes an email finder and phone lookup. It returns emails, direct dials and mobile numbers for a business contact. According to Lusha's Claude marketplace listing, a lookup can start from any of three inputs: a person's name together with their company, an email address, or a LinkedIn URL.